**New to Claude Code here. Long transcripts are a pain to move through, and my mouse wheel speed feels off. Any help for either?**

Both were addressed in Claude Code 2.1.139, released May 11, 2026. The transcript view gained these navigation keys:

- `?` shows the keyboard shortcuts.
- `{` and `}` jump between user prompts, so you can hop from one of your messages to another.
- `v` toggles the shortcut panel.

For the mouse, that release added the `/scroll-speed` command. It tunes the scroll speed of the mouse wheel and comes with a live preview, which lets you see the effect as you adjust it.